A developer building a code-review agent hoped to keep a partner's key working inside the sandbox by marking the partner as trusted. The team's organization is on Claude Platform on AWS.

That route is closed. In Claude Managed Agents (beta), the trusted organizations list lets another organization's credentials work in sandboxes, but it isn't available when any of these applies to the session's organization, the one that runs the session:

- It has HIPAA readiness turned on.
- It is on Claude Platform on AWS.
- It is on Claude Models on Google Cloud (Anthropic managed).
- It belongs to a K-12 school or district.

Such organizations must move the calls out of the `limited` sandbox instead. For the code-review agent, a result needed mid-session can come from a narrow custom tool that the team's application runs and whose input it checks.